Running on AWS does not by itself mean that a Claude model ID needs a prefix. On Claude Platform on AWS, Claude Opus 4.8 is selected with the unprefixed `claude-opus-4-8`, exactly as on the Claude API, Microsoft Foundry and both Google Cloud offerings. Prefixes are specific to Amazon Bedrock. A call there names the model `anthropic.claude-opus-4-8`, and a call through Amazon Bedrock (bedrock-runtime) names it `global.anthropic.claude-opus-4-8`.